**Newest Opus for browser use on Amazon Bedrock**

*Which is the latest Opus I can pair with the browser tool on Amazon Bedrock's Messages API?*

Claude Opus 5.5. Amazon Bedrock's Messages API supports the browser use tool (`browser_toolset_20260801`) on 10 models: Claude Fable 5.1 and 5, Claude Mythos 5.1 and 5, Claude Opus 5.5, 5, and 4.8, Claude Sonnet 5.5 and 5, and Claude Haiku 5.5.

Four models supported on the Claude API are absent from that list: Claude Fable 5.2, Claude Mythos 5.2, Claude Opus 5.6, and Claude Sonnet 5.6.

Check which Bedrock option you're using, because Amazon Bedrock (bedrock-runtime) has a separate list. That one does include Claude Opus 5.6.